Before launch, a reviewer at an online ticketing business reads the design for an agent that analyzes sales exports. The design runs self-hosted Claude Managed Agents on Kubernetes with sandboxes as plain containers, and the author has written that a container keeps the agent fully away from the host machine.

That claim needs correcting. When sandboxes run under `runc`, the standard container runtime, agents' commands share the node's kernel. A flaw in that kernel can give an agent control of the node and of every pod on it.

Anthropic recommends a sandboxed runtime, gVisor or Kata, because these separate agents' commands from the kernel. If the ticketing team's nodes can run neither and `runc` is the remaining choice, the sandbox nodes must be for sandboxes alone, with no other workloads. The checkout service, for example, belongs on different nodes.